**Q: I'm new to agent design. What are the pieces of Warp's self-improving agent setup, and which one does the real job?**

A: Warp's architecture has two skills with human feedback in between them. A skill is a file-based encoding of knowledge that keeps instructions out of the raw prompt; Warp founder Zach Lloyd describes it as "something the agent can simply look up in the course of doing its job." The two skills are the inner (base) skill and the outer (improver) skill. The inner/base skill is the one used for the task itself, since it holds the functional domain knowledge and instructions. When a pull request (PR) is opened, for example, Warp's code agent uses the base skill and context to produce its review. The outer/improver skill refines the base skill.